One message stream per turn, readable event by event and then collapsible into a finished message, is what a TypeScript developer gets from Claude's beta tool runner in streaming mode. The outer loop advances through turns, the inner loop reads the events of the current turn, and `await messageStream.finalMessage()` produces the whole message with its `content` and `stop_reason`. The mode is selected by adding `stream: true` beside `model`, `max_tokens`, `tools` and `messages` in the call to `client.beta.messages.toolRunner`.

```typescript
for await (const messageStream of runner) {
  for await (const event of messageStream) {
    // handle each event of this turn
  }
  const message = await messageStream.finalMessage();
}
```